The code-map template in Anthropic's Playground plugin closes with seven example topics for code map playgrounds, which are self-contained HTML pages that visualize architecture and let users click components to add comments. The topics are a codebase architecture explorer, a microservices map, a React component tree, API architecture, an agent system, a data pipeline, and plugin/extension architecture.